To get a documentation page written or revised in their team's style, a user of the Mintlify knowledge platform starts by describing what is needed. The writing or editing that follows ends in a pull request, so the change comes back for review. Mintlify's Claude Marketplace listing calls this "Docs drafting", and the work is done by Mintlify's Claude-powered agent.